**The `rbac_group_id` response field in Get Project Usage**

`rbac_group_id` is an optional row field of the Claude API's beta Get Project Usage endpoint (`GET /v1/organizations/analytics/projects`). It holds a tagged identifier for an RBAC (role-based access control) group in the form `rbac_group_...`, spelled the same way as in the spend-limits API. The field is present only when the request grouped by `rbac_group_id`:

```bash
curl -g "https://api.anthropic.com/v1/organizations/analytics/projects?group_by[]=rbac_group_id" \
    -H 'anthropic-version: 2026-10-21' \
    -H "Authorization: Bearer $ANTHROPIC_API_KEY"
```

The organization must be on a Claude Enterprise plan, and the key needs the `read:analytics` scope.